**Q: Quick way to see where a Claude Code session sends its telemetry? Some of our machines show nothing about it in `/status`.**

On Claude Code v2.1.331 or later, `/status` can show a **Telemetry** row that lists the host of the collector, the service receiving the OpenTelemetry data. The row appears only for terminal sessions that get their collector from the Enterprise Admin Console, where it's set as **OTLP endpoint** under **Telemetry & updates**. A session that gets its collector from shell variables or managed settings instead won't show the row. When the row is present, read how it begins: if it starts with `not sent to`, the session isn't exporting.